Nothing opened, or the tab shows an error, after you asked the `ant` CLI (1.32.0 or later) for the browser viewer of a Claude Managed Agents session. On the same machine, first copy the URL from the terminal into an address bar inside the 2-minute window. Next, stop with Ctrl+C, rerun adding `--no-browser`, and try the fresh URL. As a last resort, press Ctrl+C again and drop `--web`:

```bash
ant beta:sessions connect sesn_011CZkZAtmR3yMPDzynEDxu7
```

This gives the terminal view, which is also the immediate choice on a browserless machine, because other machines cannot connect to the local server of `ant beta:sessions connect --web`.